**`plot_confusion_matrix(cm, labels)`**

`plot_confusion_matrix` is a Python function in the Claude Cookbook guide "Classification with Claude" (May 19, 2024) that draws a confusion matrix with matplotlib. Its `cm` argument is the matrix, a grid of counts for each pairing of true and predicted category, and `labels` is the list of category names. Predicted labels run along the x-axis and true labels along the y-axis. The plot shows which insurance ticket categories are confused with each other, which helps identify where the classifier struggles. These lines from the function set the axis names:

```python
plt.xlabel("Predicted Labels")
plt.ylabel("True Labels")
plt.title("Confusion Matrix")
```